# True or false: Anthropic-provided tools on the Claude API

**1. Tools from Anthropic are passed separately from the tools you define.**
False. Both kinds of Anthropic tool appear in the request's `tools` array next to user-defined tools.

**2. If Anthropic wrote the schema, Anthropic runs the tool.**
False. That holds only for server tools, which run on Anthropic's infrastructure. For a client tool, Anthropic defines the schema and your application executes it.

**3. The wait tool needs a beta header.**
False. `wait_20261101`, part of the async tools feature, needs none. The same is true of two other client tools with a single listed `type`, `memory_20250818` and `bash_20250124`.

**4. `web_search_20250305` is still a current version.**
True. `web_search_20260209` adds dynamic content filtering and `web_search_20260318` adds response-inclusion control, but old and new versions are both current. Choose a newer one when you need its capability.

**5. The BM25 tool search type is an upgrade of the regex type.**
False. `tool_search_tool_regex_20251119` and `tool_search_tool_bm25_20251119` are two search algorithms that were released together, and neither supersedes the other.

**6. `tool_search_tool_bm25` is a valid `type` without a date.**
True. It is an alias for the latest dated version, and so is `tool_search_tool_regex`.

**7. A model that supports one version of a tool supports all of its versions.**
False as a general rule. Supported models vary by tool and by tool version. For web search and code execution, an application can check from code through the Models API whether a model accepts the tool.